**Why a search from the macOS home folder leaves out two Library folders**

A file search that starts high in the macOS folder tree, such as at the home directory, sits above two folders that Claude Code has left out since release 2.1.333. When Claude runs `find` or `grep` from such a starting point, or uses Grep or Glob in the desktop app's Code tab, it does not descend into either of these paths:

```
~/Library/Containers
~/Library/Group Containers
```

The rule was introduced for macOS and is tied to searching from above those folders.